**Pairing session notes: building a credential history screen on Claude Managed Agents**

Two developers were adding an admin screen that shows every credential a user's vault has held. A vault is the per-user credential collection in Claude Managed Agents, which is in beta.

**The list looked too short.** The first version showed two credentials where five were expected. List calls for vaults and credentials exclude archived records unless the request passes `include_archived=true`. With that parameter set, two more rows appeared.

**One row never came back.** The fifth credential had been deleted by an old cleanup script. Delete is a hard delete that retains no record, so no list parameter can recover it. The pair changed the script to archive, which purges the secret and leaves the record for an audit trail.

**The same URL appeared twice.** Two rows shared one `mcp_server_url`. This was correct: an archived credential keeps showing its key (`mcp_server_url` or `secret_name`), and the key is freed so that a replacement can be created under it. One row was the archived original and the other was its successor. The screen now groups rows by key.

**The order was reversed.** The design called for the oldest entry at the top, but list results arrive newest first. They are also paginated, so reversing only the first page would put the wrong record at the start of a long history. The code now collects all pages and then reverses the full set.